A null `path_prefixes` in a returned Claude Tag Bundle credential should not be read as "all paths"; in responses from the beta Claude API, an empty list is what signals that every path is allowed. Null appears for credentials that the API can neither update nor delete, which a person edits in claude.ai instead. The field that marks those credentials is `read_only`, set to `true`.